### Dataset curated. What does the next Claude fine-tuning step do?

It retrains the model. Fine-tuning Claude for legal summarization has four steps: identify errors, curate a dataset, perform fine-tuning, and improve iteratively. You have finished the second, so the third is next. In that step the model is trained again on your curated dataset of legal documents and corrected summaries, which adjusts its weights and parameters. The purpose is a closer fit to the specific requirements of your legal domain and a better ability to summarize documents according to your standards. Amazon Bedrock is currently the only platform on which Claude can be fine-tuned.